A business looking at changes in its payroll spend, its top-paid employees, its pay item drivers or practical ways to control payroll cost can have Claude work from connected QuickBooks Payroll data, including payroll run, employee, payslip and paycheck data. The skill for this is analyze-payroll-cost. It belongs to the Claude marketplace plugin "[Retiring] Intuit QuickBooks", which leaves the directory on Dec 22, 2026.